The finance lead at a secondhand-furniture marketplace asks why reusing stored context appears to save more on Claude Sonnet 5.5 than it did on Claude Sonnet 5 for their listing-review agent.

The answer is the price of a read from the prompt cache, the Claude API feature that bills a repeated prompt prefix at a lower rate. Anthropic re-priced the recorded tokens of three Claude Sonnet 5.5 triage sessions, each 40 requests with the 5-minute cache and no pauses. At October 12, 2026 list prices (cache reads at $0.10 USD per million tokens), a session averaged $0.51 USD, against $3.70 USD with all input at the input price: 86% saved, a factor of 7.3. At the launch read price of $0.20 USD the saving would be 82%, near the 83% measured on Claude Sonnet 5. Forecasts should use the specific model's current read price.